# Troubleshooting: on-demand Claude Code sessions that stay Queued or show Failed

**Applies to:** Claude Code self-hosted environments (public beta, Team and Enterprise plans) where the orchestrator boots a runner per session through a `spawn-runner` hook.

**Symptom:** A session shows **Queued** or **Failed** in the environment's **Activity** tab.

**Read the exit status first.** The hook's result determines what happens to the session:

| Hook result | Meaning | Effect |
| :- | :- | :- |
| Exit 0 | Submitted | The workload was submitted to your platform |
| Exit 1, or still running when `--hook-timeout` ends | Retryable | The session backs off and is re-offered; 10 consecutive failed requests block it |
| Exit 2 or higher | Non-retryable | The session is blocked from spawning |

A blocked session stays blocked until a user sends it a new message or an Owner selects **Retry** in the **Activity** tab.

**Cause: the hook waits for boot.** The orchestrator invokes `${hooks-dir}/spawn-runner` once per request and expects an asynchronous submission. A hook that blocks until the runner is up can overrun `--hook-timeout` (default 60 seconds). Submit and return.

**Cause: workloads are keyed on the session.** `CLAUDE_RUNNER_SESSION_ID` is identical on every re-request, while the order ID changes. A workload named by session ID is not created a second time while the earlier one exists. Name resources deterministically from `CLAUDE_RUNNER_ORDER_ID` only, so that redelivery of one request yields at most one runner and your platform rejects the duplicate. Don't substitute `CLAUDE_RUNNER_ACCOUNT_ID`.

**A fix to avoid:** resubmitting the workload yourself. Each order ID maps to no more than one created workload. When a runner fails to register, Anthropic issues a new request with a fresh order ID after `--expected-spawn-seconds`.